**Our coding tool asks the user to confirm something at nearly every step, which worked fine before. Should the design change for Claude Opus 4.8?**

Probably, if you want the most performance and token efficiency together. For coding products on Claude Opus 4.8, three measures apply:

- Set the effort parameter, which trades intelligence against token spend, to `xhigh` or `high`.
- Add autonomous features such as an auto mode.
- Reduce the number of human interactions required from your users.

Frequent check-ins matter because Claude Opus 4.8 reasons more after user turns, which uses more tokens. Limiting interactions comes with a condition: the first human turn needs to specify the task, the intent, and the relevant constraints upfront.